**Briefing: Content Quality Rules 11 to 14 of the S&P Global tear-sheet skill**

The tear-sheet skill, part of the S&P Global plugin in anthropics/financial-services, builds short company summaries from S&P Capital IQ (CIQ) data. Four numbered rules direct how Claude is to write their content for different readers.

**Rule 11, narrative.** The CIQ company summary counts as "an input, not an output" and is never to be pasted verbatim into any tear sheet. Every narrative section is rewritten: concise and thesis-oriented for equity research, pitchbook prose for IB (investment banking), product-focused for Corp Dev (corporate development), and plain language for Sales/BD (sales and business development).

**Rule 12, earnings highlights.** One earnings call yields different takeaways for different readers, so bullets are not to be reused across tear sheet types. Equity research wants segment-level performance and consensus beat/miss. IB wants margin trajectory and strategic commentary. Sales/BD wants strategic themes that create conversation angles.

**Rule 13, synthesis.** According to the skill, a tear sheet earns its value in the Strategic Fit Analysis, Integration Considerations, Conversation Starters and Business Overview paragraphs. These call for analytical reasoning that ties data points into a narrative. In the skill's words, "listing company names without context is not synthesis."

**Rule 14, pending divestitures.** When a company has announced a pending divestiture of a segment or business unit, the segment table gets a footnote or parenthetical noting the transaction. Corp Dev and IB/M&A tear sheets also carry a one-line note below the table with pro-forma revenue and revenue mix excluding that segment, which lets the reader evaluate the "go-forward" business without doing the math.